Dividing Claude's coordinates by the size of your original file gives wrong fractions whenever the Claude API resized that file. The returned pixels belong to the resized image, so its width and height are the correct divisors. For a 1920×1080 upload on a standard-tier model, that means 1456 and 819. In Python, the `resized_size` helper, which mirrors Claude's resize rule for given tier limits, supplies them:

```python
def to_relative_coordinates(x, y, original_width, original_height,
                            max_edge=1568, max_tokens=1568):
    resized_w, resized_h = resized_size(original_width, original_height, max_edge, max_tokens)
    return (x / resized_w, y / resized_h)
```

Match `max_edge` and `max_tokens` to the tier of the model you called.